**Diverging training versus a NaN loss**

All-zero cells or genes are the thing to look for when an scVI or scANVI run reports a NaN loss, since that symptom is attributed to bad data. Diverging training has a different cause, a learning rate set too high, and calls for a lower learning rate together with a larger `batch_size`. Anthropic's bio-research plugin lists both cases in the troubleshooting table of its scvi-tools skill's scRNA-seq integration reference.